**Two request settings that count as cached prompt content**

The cached prompt in the Claude API includes more than the conversation's words. Two settings are part of it, and an application that varies them between requests can see cache hits drop because the cached content no longer matches. Those settings are `thinking.type` and the top-level effort. Leave both fixed for the entire conversation. When a later turn needs a different effort level, per-message effort makes that change and preserves the cache.